**Code review: replace hand-joined deltas with `MessageAccumulator` (Claude Java SDK)**

A pull request streams a Claude API response in Java and tries to reconstruct the result by appending text deltas, the small text increments carried by streaming events:

```java
StringBuilder text = new StringBuilder();
try (StreamResponse<RawMessageStreamEvent> streamResponse = client.messages().createStreaming(params)) {
    streamResponse.stream()
        .flatMap(event -> event.contentBlockDelta().stream())
        .flatMap(deltaEvent -> deltaEvent.delta().text().stream())
        .forEach(textDelta -> text.append(textDelta.text()));
}
```

**Reviewer's comment 1.** This collects text and nothing else. The SDK ships a helper, `MessageAccumulator`, which assembles the whole final message from the events: content, tool calls, stop reason and usage. Use it and drop the `StringBuilder`.

**Suggested change.** Create the accumulator, hand it each event, and ask for the message afterwards:

```java
MessageAccumulator accumulator = MessageAccumulator.create();
try (StreamResponse<RawMessageStreamEvent> streamResponse = client.messages().createStreaming(params)) {
    streamResponse.stream()
        .peek(accumulator::accumulate)
        .flatMap(event -> event.contentBlockDelta().stream())
        .flatMap(deltaEvent -> deltaEvent.delta().text().stream())
        .forEach(textDelta -> System.out.print(textDelta.text()));
}
Message message = accumulator.message();
```

**Reviewer's comment 2.** Keep `peek` above the two `flatMap` calls. In that position the accumulator sees the unfiltered events, while the rest of the chain narrows them to text for printing.

**Reviewer's comment 3.** Call `accumulator.message()` only after the stream has been fully read. If reading stopped before the end, the method throws.

**Reviewer's comment 4.** This file calls `client.messages()`, so `MessageAccumulator` is the correct class. Should the code later move to `client.beta().messages()`, the accumulator has to change to `BetaMessageAccumulator`.